An engineer at a podcast production studio has deployed a server to capture interviews held over Zoom. The server is running, yet he is unsure at what moment it should begin handling a stream.

With Zoom Realtime Media Streams (RTMS), processing is event-triggered. The `zoom-rtms` skill in the partner-built Zoom plugin for Claude explains that the backend waits for RTMS start webhook events before stream handling begins. The skill's JavaScript quick start shows the pattern, ignoring every event that is not a start event. This excerpt stops where the media handlers begin:

```javascript
import rtms from "@zoom/rtms";

const RTMS_EVENTS = ["meeting.rtms_started", "webinar.rtms_started", "session.rtms_started"];

rtms.onWebhookEvent(({ event, payload }) => {
  if (!RTMS_EVENTS.includes(event)) return;

  const client = new rtms.Client();
  // media handlers follow
});
```

His server therefore needs a webhook endpoint for RTMS events, and it creates the client only after a start event arrives.